# Decision Guide: Does My MCP Proposal Need a Conformance Scenario?

SEP-2484 (created 2026-03-27) makes a conformance scenario, an executable test of a proposal's normative requirements, a condition of `Final` status for some Model Context Protocol (MCP) proposals, known as SEPs. Two questions settle whether a given SEP is covered.

**Question 1: What type of SEP is it?**

- A Process SEP deals with governance, workflow or community structure. It is exempt.
- An Informational SEP offers guidelines or best practices without normative force. It is exempt too.
- A Standards Track SEP may be covered, so continue to the second question.

**Question 2: Does it introduce or modify observable protocol behavior?**

Behavior is observable when a conformant peer can detect it. The answer is yes if the change shows up in any of these places:

- **Messages on the wire**, which a peer can inspect.
- **Transport-observable side effects**: HTTP status codes, headers, connection lifecycle or OAuth redirects.
- **Process-observable side effects for local transports**: stdio stream content or exit codes.

A yes means the conformance test requirement applies. A proposal does not have to alter a message to be in scope, because a new HTTP status code or a changed exit code is detectable in its own right.

A no means the Standards Track SEP is exempt. SEP-2484 gives three examples of this case:

- A documentation-only clarification of behavior that already exists.
- A schema annotation that changes neither validation nor runtime behavior.
- A security recommendation that describes implementation hardening instead of wire-level requirements.

The qualifiers in those examples matter. An annotation fits the example only while validation and runtime behavior stay the same, and security advice fits only while it stays away from wire-level requirements.